`organization_type_not_supported` (status 400) means the Claude Admin API's beta IP allowlist endpoints don't serve the organization's type, for example one no longer on Claude Enterprise. Use a credential from a Claude Console or Claude Enterprise organization. Organizations managed by a cloud platform can't use the endpoints either and get 403 or 404. `ip_allowlist_changes_disabled` (403) means Anthropic sets the list, so you can read it but not replace it; contact Anthropic support. `sandbox_egress_restricted` (403) means the request came from a Claude sandbox with restricted network access, so send it from outside.